The most recent idle event is not a complete list of what the client owes the agent. In Claude Managed Agents sessions with async tools, a beta feature, a thread can have the status `running` while one of its calls is waiting for the client, and such a call might be absent from that idle event. The rule for reconnecting follows from this: go through the calls in the session's history and don't skip them.